There is no way to bring back a telemetry destination once it has been deleted from an organization in the Claude API. Restoring it is impossible, and it is also unavailable for reading or listing from that point on. The irreversible operation is Delete a Telemetry Destination, sent as `DELETE /v1/organizations/telemetry_destinations/{destination_id}`, so any details about the destination that are worth keeping should be noted beforehand.